To turn a written answer from Claude Opus 5.5 (`claude-opus-5-5`) into a chart, a Python program has to pull the matplotlib code out of the reply, display the remaining prose, and run the code so that the revenue trend gets plotted. Those three actions close out the Claude Cookbook recipe "Using Haiku as a sub-agent" (March 13, 2024), which analyzes Apple's 2023 earnings reports, and they form its final stage, Step 7. The code runs only if some was found, and the recipe cautions against running model-written code with `exec` outside a sandbox.